Constructing the Go client for the Anthropic-run Claude API on Google Cloud returns an error value next to the client pointer, so a single-variable assignment won't do. The caller supplies a context and a config struct, then receives a `*googlecloud.Client` and the error:

```go
gc, err := googlecloud.NewClient(ctx, googlecloud.ClientConfig{})
```

This beta constructor for Claude Models on Google Cloud (Anthropic managed) is `NewClient`, found in the Go SDK's `googlecloud` package.